Refreshing an OAuth token for an MCP server is handled by Anthropic in Claude Managed Agents, which uses the stored refresh token to do it automatically. The token is not stored on the agent, whose `mcp_servers` array accepts `{type, name, url}` and no auth. MCP credentials live in a vault instead. They are created through this SDK method:

```
client.beta.vaults.credentials.create
```

The vault then reaches a particular session by being listed in that session's `vault_ids`.